Whether your code holds a connection open, asks on its own schedule, or waits to be called determines how it receives events from a Claude Managed Agents session. Holding a connection open for real-time Server-Sent Events is streaming, served by `GET /v1/sessions/{id}/events/stream`. Asking for one page of events at a time is polling, served by `GET /v1/sessions/{id}/events`. Waiting at your own HTTPS endpoint for Anthropic to POST session state transitions is the third method, webhooks.